A food truck operator running an eight-post campaign notices a short wait between posts and asks why all of them can't be built at once.

The pause is deliberate in the canva-creator skill of Anthropic's small-business plugin. Canva allows 100 requests per minute, and the skill treats working one calendar row at a time as the protection against hitting quota mid-campaign. Within a row, Claude fires the candidate designs in parallel and then their exports in parallel. Across rows it never parallelizes, and it waits 30 seconds before starting the next one. With the default of three candidates, that caps each burst at 3 generations plus 3 exports per ~30 seconds, well under the limit.

Job status is polled every 3-5 seconds and no faster, since tighter intervals burn quota without speeding up completion.